**Q: I'm thinking of downgrading my Claude plan, or maybe cancelling for a while. I have a limit reset I haven't used yet. Does it come with me, or will it be waiting if I come back?**

It doesn't come with you. Once a cancellation or downgrade takes effect, any unused limit reset (the occasional offer that restores usage on eligible plans) is no longer available on the Free plan or the lower plan. Coming back may not recover it either. Even if you return to the same plan or a higher one before the reset expires, Anthropic can't guarantee you'll get it back. The way to find out is to open Settings > Usage. If the reset is listed there, you can use it.